**Q: Setting up a custom connector in Claude Tag. Vendor gave me an API key. Bearer, Basic, or Body parameter?**

That depends on how the vendor's API expects to receive the secret. Match the **Credential type** to the authentication method:

- **Bearer** is for API keys and OAuth bearer tokens. It fits most SaaS REST APIs, so it is the likely choice for a plain API key.
- **Basic** is for services that use HTTP Basic authentication.
- **Body parameter** is for a token that the API wants in the request body or the query string instead of in a header.

Check the vendor's authentication instructions. If the key goes in the query string or the body, pick **Body parameter** even though the vendor calls it an API key.